A help desk ticket reaches Tomás: an analyst says Claude won't do anything with her open presentation, and she believes the deck's tag is not one that the company restricts. Their organization is on an Enterprise plan and has turned on blocking for Microsoft Purview sensitivity labels.

One explanation Tomás should consider is built into the feature. With label blocking on, Claude for PowerPoint, Claude's add-in for PowerPoint, declines a presentation in two cases. The first is a presentation that has a blocked label. The second is a presentation whose label Claude cannot read. An unreadable label is not treated as permission to continue, so Claude does not work with that deck either. Tomás can tell the analyst that a refusal does not prove her label is on the blocked list, because a label Claude couldn't read gives the same result.